Which Computer Use identifier on Claude Platform groups several member tools under one name? The same one accepts configs during setup and makes batch actions available. A further sign of it appears on results, where `toolset_name` is used. An engineer who needs any of these pieces in a Claude API integration is working with the toolset named `computer_toolset_20260801`.